The S&P Global tear-sheet skill (anthropics/financial-services) draws a thin #CCCCCC rule under every section header and implements it as a bottom border on the header paragraph itself. In docx-js, the library that generates the Word file, the setting is:

```javascript
paragraph.borders.bottom = { style: BorderStyle.SINGLE, size: 1, color: "CCCCCC" }
```

A separate paragraph and `thematicBreak` are both ruled out, since a separate paragraph adds its own spacing and leaves excessive whitespace below titles. The skill sets 12pt before the header, 0pt after it and 4pt before the next content element.